**Q: I assumed a facilitator has to approve me before I can dial into an MCP Financial Services Interest Group call. Who do I ask?**

You don't have to ask anyone. Calls of the Financial Services Interest Group (FSIG), one of the Model Context Protocol (MCP) community's Interest Groups, are open, and no approval is required either to attend or to contribute. You can listen in and you can also take part in the discussion. The group does have Facilitators, who invite agenda suggestions and help route detailed technical work to Working Groups, but attendance doesn't depend on their sign-off. Open attendance still comes with rules: the MCP Code of Conduct and Antitrust Policy apply to the meetings. The group's Discord home is `#financial-services-ig` on the MCP Contributors Discord.